**What writing, editing and removing a memory leaves behind**

Take a text document in a Claude Managed Agents (beta) memory store that is first written, later edited and finally removed. Those are three mutations, and each is captured as its own immutable snapshot. The first snapshot's `operation` field reads `created`, the second reads `modified`, and the third reads `deleted`; no other values exist for that field. Each snapshot has an ID of the form `memver_...`. The platform calls these snapshots memory versions, and they serve as the store's audit and rollback surface.